Account briefs and plans are one kind of work that sales teams hand off to Claude, according to Anthropic's Claude for sales page. A seller asks Claude to research an account across the web, filings, news, and the team's CRM. Claude returns either a one-page brief or a full account plan in the team's format. Every fact is linked to its source, and the document is ready before the first call.